`speed: "fast"` interacts with Claude prompt caching: switching between it and standard speed invalidates the system and messages caches. Enabling or disabling web search has the same result, and so does enabling or disabling citations, since each of those two toggles modifies the system prompt. In all three cases the tools cache, which holds tool definitions, remains valid.